**Which URL do I hit to change the key or bucket controls on my Google Cloud project? I put my project ID in the path.**

Swap the project ID for the project number. The beta Update Google-Managed Project Data Controls endpoint in the Claude API takes a POST request at this address:

```
POST https://api.anthropic.com/v1/organizations/providers/google/projects/$PROJECT_NUMBER/data_controls
```

`$PROJECT_NUMBER` is the numeric identifier of the Google Cloud project, for example `123456789012`. The endpoint changes the encryption key and storage bucket settings for Claude on Google Cloud's Agent Platform. Before you call it, your organization must have proved that it owns the project, and only one organization at a time can have controls turned on for a given project.